**Fable 5.1 → 5.2, same effort setting. Savings and score change?**

**Answer:** Cheaper, with lower scores, at all three levels. These figures come from Anthropic's November 3, 2026 DeepResearch Bench II measurement, on the 44 research tasks that every setting answered and the judge fully graded. Claude Fable 5.2 was run before its release.

| Effort | Cost per task vs. Claude Fable 5.1 | Score difference (95% interval) |
| --- | --- | --- |
| `low` | 61% less | -5.8 (-8.0 to -3.5) |
| `medium` | 54% less | -7.0 (-9.3 to -4.8) |
| `high` | 20% less | -4.7 (-6.4 to -3.1) |

None of the intervals includes zero, so each decline was measurable on this benchmark.